HTTP 401 during interactive work with the Claude Admin API calls for a token refresh, because `org:admin` tokens from an `ant` CLI sign-in are short-lived. Start by exporting the token again:

```bash
export ANTHROPIC_AUTH_TOKEN=$(ant auth print-credentials \
  --profile admin --access-token)
```

Should requests keep returning 401, repeat whichever `ant auth login` command you used originally, with `--admin` or with `--scope "org:admin"`, and then run the export once more.